A security engineer named Dmitri checks a laptop after its user signed in to Claude Enterprise. The managed keys that limited plugins and the browser in Claude Desktop on the company's cloud provider are all still deployed, and the app displays no alert, so he concludes that the limits are active.

That conclusion is wrong. While a user works in Claude Enterprise, most cloud provider settings for Claude Desktop don't apply to them. Permission limits, plugin limits, and browser limits are among those that stop working. Claude gives no warning about it, even when the keys remain on the computer, so a deployed key proves nothing about what is enforced.

Dmitri's team should set up replacement controls first, before the configuration change that starts the migration reaches more computers. Replacements come from organization settings, Claude Code's managed settings, and connectors, although some controls have none.